Returning from three weeks of fieldwork, Jonas, a hydrologist, wonders whether the agent that was partway through cleaning his river gauge data can pick up where it stopped.

In Claude Managed Agents, a session is one running agent instance, and it holds both the conversation history and the state of its sandbox, the Linux container where tools execute. Sessions can resume from their checkpoint until the sandbox is 30 days old. The limit on sandbox state is counted from the sandbox's creation.

So the date that matters for Jonas is when the sandbox was created. If that was the day before he left, the sandbox is about 22 days old and the session can still resume from its checkpoint. If he created it two weeks before the trip, it is about 35 days old and past the window.